At 2 a.m., Devon, the on-call engineer for a ticketing website, sees checkout failing. He has Anthropic's Engineering plugin installed and wonders what he needs to say for Claude to help run the outage.

The plugin's incident-response skill lists the situations that trigger it. Phrases such as "we have an incident" or "production is down" do. So does an alert that needs severity assessment, a status update in the middle of an incident, or writing a blameless postmortem after resolution. The triggers therefore span an outage from its start to the review that follows it.

Devon can also call the skill directly. Its argument hint is `<incident description or alert>`, so he passes either his own description or the alert text:

```
/incident-response $ARGUMENTS
```

Here `$ARGUMENTS` stands for what he supplies, such as a sentence describing the checkout failures.